**Q: We don't use an MCP allowlist. My understanding is that sec-default still stops someone's plugin from registering a tool that looks like it came from one of our servers. True?**

Yes. With no `allowedMcpServers` in managed settings, Claude Code's sec-default mod still checks a `tool.register` call from the `user` tier, where a person's installed plugins sit. The tool would be called `mcp__<plugin>__<tool>`, and if that name would read as a tool of a server the organization delivers, the registration is refused. A delivered server is either a `managedMcpServers` entry or a server of the enterprise `managed-mcp.json`, which the policy read names under that same `managedMcpServers` key.